No dedicated message tells a Compliance API client that an organization's key has stopped working. Reading local session transcripts (sessions run on users' machines) through the messages endpoint yields the ordinary "Captured content is temporarily unavailable" 503 on every page with undecryptable content, and the condition never appears as `not_captured`. Repetition is the evidence: if the 503 returns again and again for one organization, suspect its customer-managed encryption key, which may have been disabled, revoked or destroyed, or may be unreachable.